**Briefing: the report produced by the Common Room watchlist skill**

Sellers who run the watchlist skill, part of the partner-built Common Room plugin in anthropics/knowledge-work-plugins, receive a report of what changed on their accounts and champions. It opens with the three to five changes most worth acting on. Four criteria set the order: recency, signal strength, fit and deal stage.

The template looks like this:

```
## Watchlist — [window]

### Act on these
| # | Account / Contact | What changed | When | Why it matters | Next step |
|---|---|---|---|---|---|

### Champion moves
| Contact | From | To | New title | Role started | Fit | Next step |
|---|---|---|---|---|---|---|

### Also changed
[One line per account with a smaller change]

**No change:** [N] accounts, [N] champions (omit when any query hit the 50-row cap; the count can't be worked out then)
```

The heading states the window, which is the period the report covers. "Act on these" holds the top-ranked changes, each with a reason and a next step. "Champion moves" tracks people who changed companies. "Also changed" gives each account with a smaller change a single line.

The last line is conditional. Each query in the skill fetches at most the top 50 rows, and if any query reached that cap, the number of unchanged accounts and champions can't be worked out. The "No change" line is then dropped.

One entry in the next-step column covers groups of people. When several contacts show the same signal, the skill suggests enrolling them or pushing them to a call list. That work is handed off, since sequences, call lists and CRM exports go through the plugin's contact-actions skill.